Omar is adding a help assistant to a recipe app hosted on AWS, and he has a list of basic questions. How does his code prove who it is? How does he keep a back-and-forth chat going? How does he set standing instructions, and how does he get replies in a fixed shape that his program can read?

These questions map onto "Working with the API", a 9-lesson module in the Claude Academy course "Claude with Amazon Bedrock". The module covers API authentication, basic requests, conversation management, system prompts, and structured output generation. One stated outcome of the course is using Anthropic models on Amazon Bedrock for multi-turn conversations and system prompt configuration. Omar reaches this module right after the one-lesson course introduction, and he needs Python proficiency to follow it.